**Tool search tool: platform availability**

Availability of the tool search tool, which lets Claude load tool definitions on demand, is stable on these platforms:

- Claude API
- Amazon Bedrock
- Amazon Bedrock (bedrock-runtime)
- Claude Platform on AWS
- Claude Models on Google Cloud, both Anthropic managed and Google managed
- Microsoft Foundry

A condition applies to bedrock-runtime: requests must go through the InvokeModel API, because the Converse API does not offer tool search.